When an insurance claim is broken into narrow fact-gathering jobs on the Claude API, no single job needs the whole toolset. Checking coverage takes only `get_policy`; working out the payout takes `lookup_repair_estimate` and `calculate_payout`; reading the fraud record takes `check_fraud_signals`; listing prior claims takes `get_claim` and `get_customer_history`. The decomposed claims agent in the Claude Cookbook's "Cost Optimization on the Claude API" (August 9, 2026) pairs each job with just that tool set and lets a Haiku model loop over those tools independently. Each of these scoped workers is called a subagent.